**New to this. I ran `claude agents` and got a full-screen list. What am I looking at, and is the time on the right how long ago something last happened?**

That's agent view, Claude Code's research-preview screen for background sessions. It uses the whole terminal and groups sessions by state, placing pinned sessions and the ones that need you at the top. Every row has three parts: the session's name, what it's currently doing, and its age.

The age doesn't measure time since the last activity. It counts from the moment the session was created. Once a session finishes, the number stops advancing and shows how long the run took, so a completed row reading `9m` describes a nine-minute run.